A backend engineer at a fitness app company has just changed the tools of a workout-coaching agent on self-hosted Claude Managed Agents. He can start a safety review on his own, but he can't add a second agent to the review list, see the price of the run, or clear a flag that he thinks is wrong.

His role explains it. He has the `developer` role, and risk detection divides its actions this way:

| Action | `admin` | `developer` or `user` |
| --- | --- | --- |
| Run a check | Yes | Yes |
| Turn risk detection on or off | Yes | No |
| Select agents | Yes | No |
| See what a check cost | Yes | No |
| Dismiss a session | Yes | No |

Running a check is open to all three roles. For the agent list, the cost and the dismissal, he needs someone with the `admin` role.